The upload succeeded, and the developer of an orchard-management tool has the file's ID to prove it. Still, the agent asked to chart harvest yields has no spreadsheet to work on, because nothing in the code that starts the run mentions the file.

Claude Managed Agents mounts a previously uploaded file into a session through the `Resources` list given at creation. In the C# SDK, each file entry is a `BetaManagedAgentsFileResourceParams` whose `FileID` is the ID of the upload. Added to the beta call `client.Beta.Sessions.Create`, it reads:

```csharp
using Anthropic.Models.Beta.Sessions;

var session = await client.Beta.Sessions.Create(new()
{
    Agent = agent.ID,
    EnvironmentID = environment.ID,
    Resources = [new BetaManagedAgentsFileResourceParams { FileID = meta.ID }],
});
```

In this snippet `meta` is the metadata for the uploaded yield spreadsheet, while `agent` and `environment` were created during setup. The order is upload first, then create the session with the file's ID.